# Test plan: a client that answers waiting calls

This plan covers a client for Claude Managed Agents (beta, header `managed-agents-2026-04-01`) in sessions that use async tools, where the agent runs its tool calls through scripts. A waiting call is one that needs the client's answer.

1. **Known values only.** Confirm that the existing event parser works unchanged. Async tools introduce no event type, stop reason, or status; they shift the timing of a thread's status changes.
2. **Waiting call beside active work.** Leave one call unanswered while the agent responds, a script computes, or the server runs another call. Expect `running`. Expect idle with `requires_action` only after everything else is blocked on an answer.
3. **Several waiting calls.** Check that the client handles every entry in `stop_reason.event_ids`, which lists each call waiting at that moment.
4. **Final answer.** Answer the last waiting call and expect the thread to change from `requires_action` to `running`.
5. **Early transitions.** The client must tolerate `running` while calls still wait. One answer out of several can cause it, as can an accepted message, a message from inside the session, or an update that removes a waiting call's tool. The thread may then return to idle without the agent producing a response, and the client should not report that as a failure.
6. **Multiple threads.** With one thread idle and another `running`, the session must not be shown as idle.
7. **Message during a turn.** Send a message while a script is open. A turn runs until no script is open, unless a stop ends it, so a message that the agent reads before then belongs to the current turn. Do not reset any local tracking of turn limits, because those limits continue counting across messages.